Stored credential values can leave a self-hosted Claude Managed Agents deployment through a component other than the server. That component sends each listed host the credential values that you stored for it, and the hosts it contacts are the ones you list for it. It is called the egress gateway, and this traffic exists only in deployments that run it.